# Review of a Rollout Plan: Snowflake in Claude Tag

An admin drafted the following plan for giving Claude Tag access to the company's Snowflake warehouse. Each item rests on a mistaken assumption, and the reviewer's comments correct them.

**Plan item 1: "Analysts already use connectors in claude.ai, so Claude Tag will reuse theirs."**

Reviewer: The Claude Tag Snowflake connector is separate from members' personal claude.ai connectors. It reaches Snowflake through Snowflake's HTTP API, and Claude connects with its own credential rather than any person's. The plan needs a step for creating that credential.

**Plan item 2: "Authenticate with a key pair."**

Reviewer: Key-pair authentication isn't supported by this connector. It authenticates with a Snowflake programmatic access token, so replace the key pair with a token.

**Plan item 3: "Set Allowed websites to `*.snowflakecomputing.com`, as the form shows."**

Reviewer: The form displays that pattern as a hint and nothing more. A wildcard under `snowflakecomputing.com` can't be saved. Write our account's actual host into the plan, shaped like `yourorg-youraccount.snowflakecomputing.com`.

**Plan item 4: "Save the connector first, then turn it on for one pilot channel."**

Reviewer: The order is backwards. This will be our first Snowflake credential added from the **Claude's connectors** tab, and the first credential for a service is on in every workspace and channel the moment it is saved. Because we want narrower reach, we should check Claude Tag's guidance on where a new connector applies before clicking **Connect**, not afterward.